During a Friday cleanup, an admin at an invoicing software company retires several Claude Console areas that look unrelated to the product. Soon afterward, engineers on every team report that they can't sign in to their coding assistant with the company account.

One of the retired entries was the Claude Code workspace. A workspace organizes API usage within a Claude Platform organization, and Anthropic creates this particular one automatically when a member first signs in to Claude Code with their Claude Console account. Archiving the Claude Code workspace disables Claude Code sign-in through Console billing for the whole organization, which explains why the failure was not confined to one team.

A cleanup checklist should exclude this workspace while anyone relies on that sign-in. If the real goal is to restrain usage, admins can cap Claude Code's share of the organization's limits under Rate limits in the Claude Console.